Four dropdowns are sketched on a bike-share operator's admin screen for browsing cloud conversations with Claude: business unit, person, date range and scheduled job. Which of them can the server handle?

For Claude Enterprise organizations, the Compliance API lists remote sessions (those running in the cloud) at `GET /v1/compliance/apps/sessions/remote`. Three dropdowns map to parameters:

- `organization_ids[]` takes up to 500 values. Left off, the list spans every claude.ai organization the key can read.
- `user_ids[]` takes 1–10 values and matches the owning user. Setting it excludes agent-owned sessions.
- `created_at` bounds use `gte`, `gt`, `lt` or `lte` with RFC 3339 timestamps, as in `created_at.gte=2026-06-01T00:00:00Z`.

The job dropdown has no counterpart, because no `scheduled_task_id` filter exists. The screen can compare that response field itself after fetching. The key needs `read:compliance_user_data`.